Delete Service Account Workspace Member is a Claude API endpoint, listed among the beta organization endpoints, that removes a service account from a workspace. It uses the HTTP `DELETE` method, and both the workspace and the service account are named in the path:

```
DELETE /v1/organizations/workspaces/{workspace_id}/service_accounts/{service_account_id}
```

The caller needs an OAuth access token with the `org:admin` scope, since Admin API keys are refused. Default-workspace memberships are an exception to removal: the implicit one persists after the call, and an explicit one falls back to the implicit `workspace_user` membership.